The values `2026-10-21` and `experimental-claude-tag-2026-10-21` appear as header values in the example call to Get Bundle Domain, a beta Claude Tag endpoint of the Claude API that fetches one network rule of a Bundle. The date goes in `anthropic-version`, a string header. The longer value goes in `anthropic-beta`, whose type is an array of AnthropicBeta values. Both headers are marked optional for this endpoint.

```bash
-H 'anthropic-version: 2026-10-21' \
-H 'anthropic-beta: experimental-claude-tag-2026-10-21' \
```